**Briefing for the person supervising a Claude Code migration**

Anthropic's Claude Code Migration Kit involves the human at several points. Its CLAUDE.md, the manual that Claude Code sessions read, sets out what to expect.

**You restart each phase.** When a prompt says "stop and show me" or "no fan-out until I sign off," Claude hands back its evidence and exits. It is told not to proceed on inferred approval. You re-invoke the next phase, which costs nothing extra because work queues are kept on disk.

**Some commands are denied on purpose.** Inside loops, `templates/settings.json` blocks mutating version control, the compiler and long-running test commands. Claude should flag a denial to you instead of finding a way past it. A cheap typecheck such as tsc or go vet may be promoted into the loop per README Step 4, but only through an edit to settings.json at one of these sign-off gates.

**That edit may fall to you.** If the platform's self-modification protection stops Claude from changing settings.json, you make the edit by hand or serve as build daemon per prompts/05. Claude may not route around a live deny, regardless of which layer enforces it. According to the file, Run 3's agent hit this exact block and correctly escalated.

**You choose the model tiers.** The kit's guidance is that token spend concentrates in loops and that blast radius, not task prestige, sets the tier. It recommends the largest available model for writing and amending the rulebook, since errors there replicate into every translated file. Skeptic reviewers get the largest or mid tier depending on gap complexity, high-volume translation implementers get mid or small, and fixers get mid.